**For LG CNS's customers, was the main payoff of Claude Code modernization just getting projects done faster?**

No. Anthropic's customer case study on LG CNS, the IT services and digital transformation arm of LG Group, says the most meaningful change for customers is not speed. What changed is which projects can start at all. Legacy migrations that customers had deferred for years, because of cost, risk, and specialist shortages, are now realistic options. Customers discuss them as executable transformation roadmaps instead of as open-ended risks. Hyosup Bae, Director and Head of Build Center at LG CNS, made a related point about returns: "The ROI is not simply that we did it faster. The ROI is that we made a previously difficult-to-start project possible."